`anthropic.BetaSessionNewParamsAgentUnion` is the type of the `Agent` field when the Anthropic Go SDK starts a Claude Managed Agents session. Setting its `OfString` member to the agent's ID, wrapped with `anthropic.String`, references an existing agent by ID. When a specific agent version is needed, the typed `OfBetaManagedAgentsAgent` member is used instead (`OfBetaManagedAgentsAgents` in Go SDK 2.16.0 and earlier).

```go
params := anthropic.BetaSessionNewParams{
    Agent: anthropic.BetaSessionNewParamsAgentUnion{
        OfString: anthropic.String(agent.ID),
    },
}
```